**Can a resized image ever slip through?**

An application that clicks on coordinates from Claude needs to know that the model processed the image at the size that was sent. The Claude Messages API offers that assurance for each image that opts in. It applies under all modes of the server-side fallback beta. An opted-in image of unknown size doesn't get the benefit of the doubt: the API turns it away with its own message, reporting that the source dimensions could not be determined. Opting in means writing `"transformations": {"oversized_image": "error"}` on the image block.